**Team MCP servers versus personal ones in Claude Code**

Connecting Claude to a database, an API or a browser in Claude Code is done with Model Context Protocol (MCP) servers, and where a server is configured depends on who uses it. One meant only for you is stored in `~/.claude.json` in your home directory. One that everyone on the project relies on is project-scoped and is defined in the project's `.mcp.json` file.